Kwame runs the cluster at a payments startup, where an ingress already handles certificates and decrypts HTTPS for every internal service. He is adding the server that developers will use to reach Claude and wonders whether it needs a certificate too.

It doesn't. The Claude apps gateway takes its network settings from the required `listen` section of `gateway.yaml`: `host`, `port`, `public_url`, an optional `tls` block with `cert` and `key` paths, and `trusted_proxies` for the proxy's source ranges. Behind a TLS-terminating ingress, the `tls` block is omitted.

```yaml
listen:
  host: 0.0.0.0
  port: 8080
  public_url: https://claude-gateway.internal.example.com
  # tls:
  #   cert: /certs/gateway.crt
  #   key: /certs/gateway.key
  trusted_proxies:
    - <your-proxy-source-ranges>
```

Kwame replaces the placeholder with his ingress ranges. If a relay isn't listed in `trusted_proxies`, the gateway sees the relay's address instead of the client's.